**Which setting decides when an unused workspace gets cleaned up, and does pausing the agent suspend it? We have one Compose server and one Kubernetes cluster.**

Each platform of self-hosted Claude Managed Agents has its own setting, and idle time can keep counting during a pause.

- **Docker Compose:** `CMA_SANDBOX_WORKSPACE_KEEP` in `.env` sets the idle limit, 7 days by default. The next check after an unpause can delete a `/workspace` volume that is past it.
- **Kubernetes:** `dispatcher.retentionDays` sets the number of days. They restart from zero only if the dispatcher recorded the pause, which it does only while the setting is above `0`. It checks every 5 minutes. On a release other than the latest, check whether this setting can delete files during a pause.

An administrator can reset a session's idle time with an update session request that changes nothing.